A solar installation planning tool has an open task titled "get the qualifying-companies file and comparison script from Anthropic." Then the founder recalls that Anthropic told her the tool's clients submit their own applications.

That closes the task. A platform that Anthropic told its customers apply directly for Enterprise Frontier Safeguards (EFS) needs neither the eligibility list nor the matching script. It follows the flow for onboarding a customer who applies to Anthropic, which takes the place of the three standard steps: checking eligibility, creating and marking the user profile, and waiting for approval.

Two conditions come with that flow. When setting up its organization, the company accepts the EFS terms even if it accepted the zero data retention (ZDR) terms. Until the flow's last step, each client is served as a customer without EFS.